`return "", "", False, usage` is how the evaluation version of Anthropic's Python ticket classifier handles a request that Claude declines. The summary and intent are empty, and `False` marks the classification as wrong:

```python
usage = message.usage
if message.stop_reason == "refusal":
    return "", "", False, usage
```

No error is raised, so a single refusal does not end the evaluation. The Claude API call's token usage is still passed back, because some refusals are billed.